**Recovering from a damaged Claude Code file**

If Claude Code shows a dialog about a damaged file in your home directory, you may be able to go back to a backup from right there. On January 6, 2027, version 2.1.361 put a restore-a-backup option into that dialog. The file concerned is `~/.claude.json`, and the dialog is the one triggered when it is damaged.